A stack trace reveals where code failed, yet it doesn't explain why a validation rule triggered or what an external service returned. Production log volumes are also massive, and parsing them takes domain expertise. Anthropic cites these as the limits of examining logs with tools like Splunk or ELK, a method it considers effective under two conditions: error messages that clearly point to the problematic code, and logs with enough business context. The assessment comes from "Fix software bugs faster with Claude," dated October 28, 2025.